Dividing by 914400 turns a python-pptx position or size value into inches. For a placeholder `ph`, the conversion is written once per measurement, and the slide's overall size from the presentation object `prs` is treated the same way.

```python
left = ph.left / 914400
top = ph.top / 914400
width = ph.width / 914400
height = ph.height / 914400
print(f"Dimensions: {prs.slide_width/914400:.2f}\" x {prs.slide_height/914400:.2f}\"")
```

The constant appears throughout the template analysis code of ppt-template-creator, a skill in Anthropic's anthropics/financial-services GitHub repository that builds reusable skills from PowerPoint templates.